**Q: I've used Claude artifacts for ages. Aren't these inline custom visuals the same thing under a new name?**

No, and the main practical difference is persistence. Artifacts are persistent and shareable from the start. Custom visuals, the beta diagrams and charts that Claude renders inline on web and desktop in chat and Cowork, help you think in the moment and stick around only if you choose to keep them. When you want to build something lasting, such as a tool, an app or a document to share, ask Claude to create an artifact instead. If a custom visual turns out to be worth keeping, Save as artifact converts it into one.